Adaeze leads a mobile team that is adopting Claude Code. Her notes mix three kinds of wishes: some for herself, some for the app's repository, and some that should bind the whole company. She needs to know where each goes.

Claude Code sorts settings by scope, meaning the set of people and projects that a setting applies to: only you, everyone in a project, or everyone in your organization. It reads four files, each with its own scope:

| Scope | File |
| :- | :- |
| User | `~/.claude/settings.json` |
| Shared project | `.claude/settings.json` |
| Project local | `.claude/settings.local.json` |
| Managed | `managed-settings.json` and other managed sources |

An organization can also deliver managed settings from the claude.ai console. Adaeze's own wishes go in the User file (all her projects) or the Project local file (one project), the repository's go in the Shared project file, and company-wide ones belong in Managed settings, which her organization deploys.